Yusuf administers several Slack workspaces for an engineering firm on Slack Enterprise Grid. Looking at one workspace in Terraform, he needs to identify a channel that sits under another workspace, using the identifiers that Slack itself assigns.

The Anthropic Terraform provider (public beta) exposes them on the `anthropic_beta_claude_tag_slack_workspace` resource. Under per-setting entries such as `sources.instructions` and `sources.model`, the `slack_grid_channel` source has a read-only `slack` attribute with Slack's own identifiers for the channel under that other workspace. It contains two read-only strings:

```text
sources.model.slack_grid_channel.slack.channel_id
sources.model.slack_grid_channel.slack.workspace_id
```

The first, `channel_id`, is Slack's identifier for the channel and starts with `C` or `G`, such as `C0456EFGH`. The second, `workspace_id`, identifies the workspace that the channel is in and starts with `T`, such as `T0123ABCD`. The same two fields exist under `sources.instructions.slack_grid_channel.slack`.